The primary thread of a Managed Agents session on Amazon Bedrock appears at the start of the session's thread list, ahead of its children, which are arranged by when they were spawned. A child spawned earlier is therefore listed before one spawned later. This ordering belongs to the `data` array that List Session Threads returns in the beta Managed Agents API of the Claude API. The object type of the array's entries is named `BetaManagedAgentsBedrockSessionThread`.